**Platform comparison: Claude data residency across hosting options**

Two things differ by platform when you run Claude with geographic controls: whether US-only inference carries Anthropic's 1.1x multiplier (on Claude 4.6 and later models), and how workspace geo, the setting for data at rest and endpoint processing, is handled.

| Platform | US-only pricing |
| --- | --- |
| Claude API (first-party) | 1.1x with `inference_geo: "us"` |
| Claude Platform on AWS | 1.1x with `inference_geo: "us"` |
| Claude Models on Google Cloud (Anthropic managed) | 1.1x with `inference_geo: "us"` |
| Claude in Microsoft Foundry | 1.1x for Azure-hosted deployments of the US Data Zone Standard type |
| Claude Models on Google Cloud (Google managed) | Partner's own regional pricing |
| Amazon Bedrock | Partner's own regional pricing |

Watch the similar names. The two Google Cloud offerings price differently depending on who manages them, and Claude Platform on AWS follows Anthropic's multiplier while partner-operated Bedrock does not.

Workspace geo can't be configured on two of these platforms. On Claude Models on Google Cloud (Anthropic managed), all workspaces use `"us"` and the Claude Console shows no **Workspace geo** field. On Claude Platform on AWS, Claude Managed Agents sessions get an effective workspace geo of `"us"`.

That effective workspace geo is a separate matter from where an agent's model requests run. For Managed Agents, the 1.1x rate is tied to inference geo: when the agent's model configuration pins `inference_geo` to `"us"`, model requests in that agent's sessions are priced at 1.1x the standard rate.